**The single-agent-loop skill's rule for unavailable commands**

The `single-agent-loop` skill in Anthropic's single-agent-loop-kit repository relies on six commands, including `/claude-api build-eval` and `/skill-creator`, and it gives Claude a rule for when one is missing: "If one of them is not available in the session, say so and do that part by hand from the step file." A step file is the instruction file for one stage of the skill's process, such as `steps/01-baseline.md` or `steps/03-fold.md`.